**A customer asked, "Can we switch off our key ourselves?" What do I tell them?**

We run a platform on Enterprise Frontier Safeguards and I don't want to overpromise.

Tell them yes, provided that they hold the key. In Enterprise Frontier Safeguards (EFS), revocation belongs to whoever holds the key, and it applies to the traffic that uses that key. A customer with a key of their own can revoke it for the traffic using it. If you hold the key, the ability to revoke is yours. Holding a bucket isn't the same as holding a key, since a customer can bring a bucket without one. A customer's need to revoke their key is one of the two reasons to use a customer's own bucket and key.